# Organization API Key Endpoints in the Claude API

An API key is the credential that a program presents when it calls the Claude API. An organization's keys can be managed in code through a group of endpoints that share the base path `/v1/organizations/api_keys`. The group covers six operations: listing keys, retrieving one key, updating a key, enabling it, disabling it and revoking it.

Listing works on the base path itself. The List API Keys endpoint is a GET request with nothing appended:

```
GET /v1/organizations/api_keys
```

The other five operations target one key, identified by an `api_key_id` placed in the path. Two of them use exactly the same URL and differ only in the HTTP method:

```
GET  /v1/organizations/api_keys/{api_key_id}
POST /v1/organizations/api_keys/{api_key_id}
```

With GET, the request is Retrieve API Key. This Admin API endpoint looks up a single key in the organization by its ID and returns information about it. It has to be called with an Admin API key, and it is meant for programmatic key management. The key's secret value is never part of the response, so retrieval describes a key without revealing it.

With POST, the same path becomes Update API Key. A client that reads a key and then changes it keeps the URL and switches the method.

Enabling, disabling and revoking are also POST requests, and each adds its own name as a final path segment after the key's ID: `/enable`, `/disable` or `/revoke`.